The `model` parameter of a Claude Messages API request names a supported model. The Opus IDs are `claude-opus-5-6`, `claude-opus-5-5`, `claude-opus-5`, `claude-opus-4-8`, `claude-opus-4-7`, `claude-opus-4-6` and `claude-opus-4-5-20251101`. The Sonnet IDs are `claude-sonnet-5-6`, `claude-sonnet-5-5`, `claude-sonnet-5` and `claude-sonnet-4-6`. For Haiku, the IDs are `claude-haiku-5-5` and `claude-haiku-4-5-20251001`. Fable has `claude-fable-5-2`, `claude-fable-5-1` and `claude-fable-5`, and Mythos has `claude-mythos-5-2`, `claude-mythos-5-1`, `claude-mythos-5` and `claude-mythos-preview`.